**My Claude Code mod opens a pane with a text field, but what I type doesn't land in the field. What am I missing?**

Check two levels of focus. First, the pane, which is the region where a Claude Code mod draws its elements, needs keyboard focus. The mod requests it by passing `focus: true` when it opens the pane:

```javascript
on('command.run', { command: 'gallery' }, async ($) => {
  await $.ui.open({ id: 'gallery', focus: true, closeOnEscape: true })
  return {}
})
```

Second, the `Input` element itself must have the focus, because typed letters reach it only then. The user moves between controls with Tab. A focused `Input` is easy to recognize in the terminal: its label turns bold and a cursor appears.